SharedArrayBuffer is a requirement for three features of the Zoom Meeting SDK for Web: HD video, gallery view and virtual backgrounds. The `zoom-meeting-sdk-web` skill, part of the partner-built Zoom plugin in anthropics/knowledge-work-plugins, includes its setup and gives a troubleshooting step tied to it. If HD video is not working, the skill's fix is to enable the SharedArrayBuffer headers.